Once a screen share ends, the window that displayed it should be cleared or given a placeholder. The Zoom plugin's Windows example for the Zoom Video SDK does this as the last step of its stop handling:

```cpp
// Clear the share window or show placeholder
InvalidateRect(mainShareWindow_, NULL, TRUE);
```

Before that, it calls `unSubscribeWithView(mainShareWindow_)` on the canvas from the share action, provided the share is subscribed, and removes the subscription from its tracked list. The trigger is `ZoomVideoSDKShareStatus_Stop`, which `ScreenShareManager` routes to `HandleShareStop`.